Running one turn's browser calls in order, and halting execution after the first error, takes a single boolean in Python. This applies to the beta browser toolset of the Anthropic Python SDK when used without the tool runner. While nothing has gone wrong, each `call` goes to the driver `browser`, and its outcome is added to the `results` list:

```python
result = browser.tool_result(call)
failed = bool(result.get("is_error"))
results.append(result)
```

After an error, the loop appends an error result reading "Not executed: an earlier action in this turn failed." and hits `continue`. The boolean is `failed`, and it starts each turn as `False`.